**Q: The terminal keeps telling me my connector `isn't connected yet`, though I've got claude.ai open in my browser. What am I missing?**

Unless the message starts with `Stopped waiting`, Claude Code's `claude mcp add --web` is still running and waiting for you to finish on claude.ai. Make sure the browser uses the same account and organization that Claude Code is signed in to, which the command prints when it has them. The wait lasts up to 10 minutes. After `Stopped waiting after 10 minutes`, do what the rest of that message says.

You may instead see `Claude Code can't tell yet whether`. The command continues in that case too, and you press Enter once you've finished on claude.ai.